A backend engineer named Tomás saves Claude API conversations to a database between steps of a parts-ordering workflow on Claude Sonnet 5.5. To keep rows small, he shortens a long, unreadable string attached to Claude's reasoning. Every time he reloads a conversation and sends tool results, the request fails with a 400 error.

The string he shortened is the `signature` of a thinking block, the content block that holds Claude's reasoning under extended thinking. It is a cryptographic signature over the full, unsummarized reasoning, even when `"display": "summarized"` means that only a summary is visible. The Claude API rejects any thinking block whose signature doesn't verify, so the block has to be stored and sent back unchanged.

Altering just four characters, as in this Python snippet, is enough to get the request rejected:

```python
block_dict = block.model_dump()
if block_dict["type"] == "thinking":
    block_dict["signature"] = block_dict["signature"][:-4] + "AAAA"
```

Tomás should persist each block byte for byte.